**Onboarding a teammate tomorrow. What's the shortest list of methods that explains class-based tools in the Anthropic Java SDK?**

Three methods, all used with the beta messages API (`com.anthropic.models.beta.messages`), cover the round trip between your Java class and Claude:

1. **Register.** `MessageCreateParams.Builder.addTool(Class<T>)` puts the tool in the request. The class name supplies the tool name, and its fields define the parameters.
2. **Read.** When the response contains a tool call, `BetaToolUseBlock.input(Class<T>)` parses the JSON parameters into an instance of that class.
3. **Reply.** After your code has run the tool, `BetaToolResultBlockParam.Builder.contentAsJson(Object)` passes the result back to Claude.

One warning for the new teammate: tool classes must be top-level or `static` nested classes, because Jackson Databind, which deserializes the inputs, cannot instantiate non-static inner classes.